Knowing the model name is only half of the check when you want to know which rules govern reasoning sent back to Claude from a previous turn. The platform matters too. Claude Fable 5.1, for example, has the feature on Amazon Bedrock but is not listed for it on Microsoft Foundry (hosted on Azure), and Claude Mythos 5.2 has it on the Claude API but is not listed on Claude Platform on AWS. That feature is preserved thinking, which determines whether a returned thinking block is usable and is offered on select models only.